**How to Set Up and Send an Interview with Qode's Tracy AI Interviewer**

These steps follow the Claude marketplace listing for Tracy AI Interviewer, a plugin from Qode that runs one-to-one AI video and audio interviews. The host is the person who creates the interview.

1. **Sign in from Claude.** A Tracy AI Interviewer account is required. Your first sign-in from Claude creates it. The plugin reads and changes only your own interviews.
2. **Describe the interview.** Tell Tracy AI Interviewer who you are interviewing and what you want to find out.
3. **Check the suggestion.** From that description, Tracy proposes a title, 5 to 8 questions, and the fields that each result should report.
4. **Edit and save.** Review the questions in the chat, change any that need changing, and then save the interview.
5. **Choose how to reach people.** You can invite participants by email, or you can turn on a public link that may be posted anywhere.
6. **Read the preview and confirm.** Before anything is sent, Tracy shows you who will receive what. It acts only after you confirm.

Each participant gets a private link by email, and the sending address is tracy@qode.world. That private link belongs to the individual participant, whereas the public link in step 5 is the one a host can post openly.

On cost, the listing says that your first 3 interview results are free.